Three developers on a tutoring app each have a pet idea for shrinking their Claude API bill, and the tickets are piling up in no particular sequence. The tech lead wants one ordered plan. The Claude Cookbook guide "Cost Optimization on the Claude API" supplies the checklist that Anthropic's Applied AI team uses, in this order:

1. Before optimizing: get it working on a capable model, build an eval and measure a baseline.
2. Prompt caching: reuse tokens on later turns.
3. Input token management: let the model discover context via tools.
4. Agent-loop efficiency: keep multi-turn context from compounding.
5. Output token management: tighten generation constraints.
6. Batch API: defer non-interactive work to an async queue.
7. Model selection and effort: find the cheapest tier that clears the quality bar.

The levers are applied one at a time, and model selection comes last because it directly constrains the product's intelligence.